The Developer Console's Usage tab and Cost tab, both new on June 27, 2024, reported Claude API usage and billing along three dimensions: dollar amount, token count, and API key. Usage was at console.anthropic.com/settings/usage and Cost was at console.anthropic.com/settings/cost. A later update, on December 4, 2024, added the ability to group by API key on these two pages.